**In the Anthropic TypeScript SDK the method is `countTokens`, so naturally the result field is camelCase as well, right?**

No, the two names follow different conventions. The method for Claude's token counting endpoint is camelCase in TypeScript, but the field that holds the count stays snake_case: `.input_tokens`.

```typescript
const resp = await client.messages.countTokens({model, messages});
console.log(resp.input_tokens);
```

Here `client` is your Anthropic client, `messages` holds the text to count as the content of a `user` message, and `model` is the model ID. Use the ID you will send for inference, for example `claude-opus-5-6`, because token counts differ by model. The Python SDK spells the method `client.messages.count_tokens` and reads the same `input_tokens` field from the result.